# Field guide to messages in the OpenShell demo

Several outputs of the NVIDIA OpenShell demo in anthropics/claude-quickstarts, which runs Claude Managed Agents sessions in policy-governed sandboxes, are easy to misread. Each is explained below.

**"Status: Connected"** is what `openshell status` should print after installation. The installer starts the gateway, the local service that creates sandboxes and holds their policies and logs. The demo was tested with OpenShell 0.1.2, and 0.0.x releases have a different CLI.

**`stream disconnected; reconnecting`** appears once, roughly ten seconds into a sandbox's life. OpenShell reloads its settings a single time and closes open connections, after which the worker reconnects without dropping a tool call.

**`session idle after end_turn; stopping`** is the worker's normal exit, printed about a minute after the agent finishes.

**`Permission denied`** on `echo hi > /etc/hi.txt` comes from the file policy: `/etc` falls under `read_only`. The same write under `/workspace` or `/tmp` succeeds.

**`curl: (7) Failed to connect to example.com port 443`** means that no rule names the host, so `connect()` fails at once.

**A `policy_denied` body** answers `curl -sS https://api.anthropic.com/v1/models`:

```
{"binary":"/usr/bin/curl","detail":"GET /v1/models not permitted by policy","error":"policy_denied",...}
```

This HTTP 403 is OpenShell's own. The host is allowed, but the route is outside the six that the policy permits.

**An empty `/workspace` on a follow-up message** can occur when several hosts poll one environment. A sandbox lives on a single host's gateway, so another host that claims the follow-up starts without the earlier files. Concurrency on one host comes from running `./start.sh` in several terminals, one per concurrent session, with the environment's queue distributing the sessions.